Ingrid designs the interface of an existing MCP client. Users approve a server's first request to the model, but later rounds pass unseen, and they ask what is being looked up.

For Model Context Protocol sampling with tools, where servers request LLM generations through a client declaring `sampling.tools`, MCP's example flow keeps a human involved at four points. The client presents:

1. The initial request, to approve or modify.
2. The LLM's tool calls, for review.
3. The continuation carrying tool results, for approval.
4. The final response, for approval before it returns to the server.

The protocol mandates no particular interface, but there SHOULD always be a human able to deny sampling requests. Sampling is deprecated as of protocol version `2026-07-28`; new implementations SHOULD NOT adopt it, and existing ones SHOULD migrate to LLM provider APIs directly.